**Q: I want longer, more detailed write-ups from Claude Fable 5.2. Should I crank effort up to get them?**

Raising effort won't get you there. On Claude Fable 5.2, effort has little effect on how long the assistant's responses are. A higher level changes how much the model thinks, how many tool calls it makes, how long the turn lasts, and how many tokens it uses, but the reply length stays largely the same.

Length and tone are controlled through prompting. State in your prompt how long and how detailed the write-up should be and what voice it should take. The reverse case works the same way: to get shorter replies, ask for them in the prompt instead of lowering effort.